A banker who sources new deals sees colleagues using AI to build presentations and wonders whether such tools will ever reach the rest of a transaction, including his end of it.

Rogo, an AI platform built for finance, said it was heading that way. In a Q&A with Anthropic, Head of Product Strib Walker said Rogo was extending Felix, its agent orchestrator for end-to-end financial workflows, and the broader platform beyond material creation to the full arc of a deal process, "from origination through execution." He said Claude's strengths in long-context reasoning and artifact generation, the creation of outputs such as decks and financial models, were a part of what makes that possible; the versions he named as integrated at Rogo were Claude Opus 4.7 and Claude Sonnet 4.6. Walker added that Rogo expected the workflows it takes on to get longer and more complex.